**Java, Claude tool runner: can I block a pending tool call from the loop?**

Yes, Java supports this. The Claude Java SDK's tool runner (beta) automates the agentic loop of calling the API, executing your tools and returning their results, and each iteration gives you the assistant message before any tool runs. Inspect the tool call in that message, then take over with `runner.setNextParams(...)`. A take-over means that you send the assistant message and a `tool_result` for every call yourself. In the Java SDK, doing so stops the tool function from running.

Don't assume the same of other languages: in Python and C# the function still runs after a take-over, and Go has no take-over at all. Also put a limit on the number of turns.